Every request from a new command-line tool comes back 404. The tool, written for a construction company's IT staff, lets someone type `check northeast-division` and puts that friendly name straight into the URL to fetch the division's Claude security control results.

The path value is the problem. In the Compliance API's Security posture endpoint, `organization_id` must be the `uuid` of a linked organization as returned by List organizations. Any other value returns 404, including a nickname like this one.

The fix is to call List organizations, keep a mapping from the staff's nicknames to each `uuid`, and build the path from the `uuid`:

```
GET /v1/compliance/organizations/91012d09-e48b-438e-a489-1bebfd8fa6f9/security_posture
```

The Compliance Access Key also has to cover the organization. A key for the parent organization can name any linked organization, while a key for a single organization can name only its own.